**`usage.list_cost` in a Claude Managed Agents session**

`list_cost` reports the cumulative cost of a Claude Managed Agents (beta) session across all turns, priced at public list rates. It belongs to the `usage` object of the session returned by Create Session (`POST /v1/sessions`). Its type is `BetaMonetaryAmount` or null, and a `BetaMonetaryAmount` pairs a string `amount` with a `currency`. The field is absent until cost tracking is available for the session.

```json
"list_cost": {
  "amount": "2500",
  "currency": "USD"
}
```